**I only care about token counts in my hillclimb report. Where do the other runtime columns come from, and which file do I edit?**

They are the renderer's default set, used whenever `state.json` has no `perf_fields`: `cost_usd`, `in_tokens`, `out_tokens`, `web_searches`, `tool_calls` and `latency_s`. To replace them, write your own list into `.claude/hillclimb/<flow>/_state.json`, where `<flow>` is your flow's name:

```json
{ "perf_fields": [{ "id": "in_tokens" }, { "id": "out_tokens" }] }
```

The built-in adapter, which reads your run directory and produces the `hillclimb/v2` state for the renderer, passes `perf_fields` through from that file when present. It does the same for `metrics`. Editing that one file is enough, and no custom adapter has to be written.